**Q: I'm new to this. Someone suggested putting all my agents in a "group chat." Is that an actual design pattern, where they just discuss the problem together?**

A: Yes. Anthropic's "Building Effective AI Agents" guide calls it group chat orchestration and lists it as one variation of collaborative multi-agent systems, the kind in which agents interact as peers without central control. Several agents take part in one shared conversation thread and collaborate through discussion. The guide names three things they can do this way: solve problems, make decisions or validate work. The shared thread is the means by which the agents coordinate and share context.